**Traditional and AI-native SDLC as a spectrum**

Claude Academy's AI-native SDLC playbook compares two versions of the software development lifecycle (SDLC): the traditional one and an AI-native one supported by Claude. It presents them as the two ends of a spectrum. Most organizations sit somewhere between those ends, so the stage-by-stage comparison marks out the extremes and does not sort every organization into one column or the other.